**Making a prior authorization decision defensible**

Defensibility is the stated purpose of recording everything about a prior authorization decision. Three habits serve it in Claude's instructions: the rationale for the decision is always documented, references to the coverage policy are included, and confidence and quality metrics are written down. Skipping the rationale is named as a common mistake. In the `audit` block of `waypoints/decision.json`, the `confidence` field takes HIGH, MEDIUM or LOW. This call for a complete audit trail comes from Decision & Notification, Subskill 2 of the Prior Authorization Review skill in Anthropic's anthropics/healthcare repository on GitHub.